Writing a teardown runbook for a brewery's wholesale ordering portal, an engineer wonders which cleans up more: the button in the Claude Console or a scripted request. She hopes that one of them also clears the Google Cloud Storage bucket that the team set up for Anthropic and never used.

Neither does. In customer-owned storage, a feature of Enterprise Frontier Safeguards (beta), both routes remove only Anthropic's record of the bucket. The Claude Console calls that record a storage destination and offers **Delete** in its row menu. The Admin API calls it an External Storage and has a delete request. After either one, the bucket is still in the brewery's Google Cloud project, and so are the grants made to Anthropic.

Her runbook should therefore list the bucket and grants as remaining. It should also note that the record can be deleted only if no workspace has ever used it.